Reco monitors Claude Enterprise for AI security threats, posture risks, and identity anomalies. It ingests activity logs and conversation data through the Claude Compliance API, then uses them to detect abuse of MCP (Model Context Protocol) servers, permission escalations, and unauthorized access. The violations it surfaces are mapped to frameworks including MITRE ATT&CK and the OWASP LLM Top 10, among others.